Connecting an Amazon S3 bucket for customer-owned storage, part of the Enterprise Frontier Safeguards beta, begins on the Claude Console's Data retention page with **Organization** selected at the top. Two buttons lead into the dialog: **Connect storage** starts it, and **Finish setup** returns to a dialog that you began earlier. Look for them under **Storage destinations**. The record that the Claude Console keeps of your bucket is called a storage destination.